Four details get recorded with a preliminary patent search: when it ran, what query was used, which jurisdictions it covered, and any date window applied (current in-force patents, recent published applications). The search runs across the technical description of the product and depends on Solve Intelligence being connected. A patent-research MCP, for example a PatSnap export or Google Patents Public Datasets, is also used when one is available. These instructions to Claude come from `fto-triage`, the freedom-to-operate skill in Anthropic's claude-for-legal ip-legal plugin.